**Two quick admin questions on Claude Enterprise model restrictions: could I lock someone out of every model by accident, and how fast do changes land in Claude Code?**

You can't remove everything through the claude.ai admin console. Haiku models are always available and can't be disabled there, so each member retains at least one model to work with.

Timing has two parts. New requests follow an access change within about a minute. The `/model` picker in Claude Code lags behind: it shows the change only once a new session starts. A member with a session already open can therefore see an outdated picker list until they start another one. These organization model restrictions require Claude Code v2.1.187 or later.